**Decision Guide: Which Zoom Contact Center Scope Links Users to Regions, Roles and Skills?**

This guide follows the granular OAuth scopes reference in the Zoom plugin for Claude, which maps Zoom Contact Center API endpoints to scopes, the permission strings of an OAuth app. Endpoints that connect users to a region, role or skill have resource names that differ from those of the region, role or skill itself.

**If the app places users in a region,** the endpoint is Assign users to a region and the scope is `contact_center:write:region_user:admin`.

**If it needs to see who is in a region,** List a region's users calls for `contact_center:read:list_region_users:admin`.

**If it gives a role or takes one away,** two scopes apply. Assign a role uses `contact_center:write:role_user:admin`, and Unassign a role uses `contact_center:delete:role_user:admin`.

**If it reports who holds a role,** the reference matches List users of a role with `contact_center:read:list_role_users:admin`.

**If it reports who has a skill,** List users of a skill uses `contact_center:read:list_skill_users:admin`.

**If it manages the skills themselves,** the scopes are on different resources. Skills (`skill`) and skill categories (`skill_category`) each have read, write, update and delete `:admin` scopes, as in `contact_center:write:skill_category:admin` for Create a skill category. Listing them is separate again: `contact_center:read:list_skills:admin` for List skills and `contact_center:read:list_skill_categories:admin` for List skill categories.

A naming habit runs through the user-related scopes above. Those that change an assignment end their resource in the singular `_user` (`region_user`, `role_user`). Those that list members begin with `list_` and end in the plural `_users` (`list_region_users`, `list_role_users`, `list_skill_users`).